**I'm only changing the main model. Can that affect our advice panel?**

*Our UI shows users what the advisor told the agent in Claude Managed Agents. We aren't planning to touch the advisor, so I figure the panel is safe.*

It may not be. The advisor, a second model that the agent consults, has to form a valid pair with the agent's model, so a new agent model can force an advisor change. With some advisor models in Claude Managed Agents (beta), the agent reads the full advice while your client sees only a placeholder, and the new model might pair only with an advisor of that kind.

Because your code reads the advice, check how consultations work and which result variant the advisor returns before you change either model.